When a chart needs to be interactive, a scatter can color points by category, size them by another column and list extra fields through `hover_data`. A time-series line chart can be built with `px.line`, given `hovermode='x unified'`, and saved as an HTML file with `write_html`. Both examples rely on Plotly Express and appear in the data-visualization skill that ships with Anthropic's Data Analyst plugin (anthropics/knowledge-work-plugins).

```python
import plotly.express as px

fig = px.scatter(df, x='metric_a', y='metric_b', color='category',
                 size='size_metric', hover_data=['name', 'detail_field'],
                 title='Correlation Analysis')

fig = px.line(df, x='date', y='value', color='category',
              title='Interactive Metric Trend',
              labels={'value': 'Metric Value', 'date': 'Date'})
fig.update_layout(hovermode='x unified')
fig.write_html('interactive_chart.html')
```